**Harvey**

Harvey is domain-specific AI for legal and professional services, listed in the Powered by Claude directory of businesses that use Claude on claude.com. Its entry says it streamlines workflows in contract analysis, due diligence, compliance and litigation. The same entry states that global law firms and Fortune 500 enterprises use Harvey to drive efficiency and faster decision-making across their operations. It is tagged Communications and Business intelligence.